Renaming is the fix when an existing agent already has its own custom tool called `wait` and you want to adopt async tools, the Claude Messages API feature for sending slow tool results later. Your tool can't stand in for the one that the feature requires, and the two aren't allowed side by side in `tools`. Choose a different name for yours, then declare the wait tool with type `wait_20261101`, whose name is always `wait`.